A junior attorney on the seller's side is nervous about leaving something out, so he proposes listing every contract the company has signed. His supervisor wants to know whether more is really safer.

The material-contract-schedule skill in the corporate-legal plugin (anthropics/claude-for-legal) runs a cross-check before delivery that tests the schedule in both directions. The yardstick is the purchase agreement's definition of Material Contract, which is made up of prongs, such as a dollar-value threshold or a change-of-control provision. The first test is completeness: every contract that met a prong must be on the schedule. The second is no over-disclosure: a contract that meets no prong must not be there. The skill's reason is that the schedule supports a rep, the agreement's representation that Schedule 3.X lists all Material Contracts: "it's a rep, not a data dump." The junior attorney's everything-list would pass the first test and fail the second.